**Proxy problems that block Microsoft sign-in in Claude Desktop**

When the script set in `egressProxyPacUrl` routes Microsoft's login host through a proxy, the local Microsoft 365 connector depends on that proxy to sign users in. Sign-in fails if the proxy shows an untrusted certificate, demands its own sign-in, blocks the host, or cannot be reached. Administrators can repair the proxy or change the script so that it bypasses the proxy. Claude Desktop on 3P reports the failure as "Couldn’t reach login.microsoftonline.com through your organization’s proxy".